**Choosing the editor tool type for Claude 4 and later**

To let a Claude 4 or later model, such as `claude-opus-5-6`, read and change files, the Messages API request must identify Anthropic's text editor tool with the right pair of values. The name to give is `str_replace_based_edit_tool`, and the type for these models is `text_editor_20250728`. A Python SDK call uses them together:

```python
client = anthropic.Anthropic()

response = client.messages.create(
    model="claude-opus-5-6",
    max_tokens=1024,
    tools=[{"type": "text_editor_20250728", "name": "str_replace_based_edit_tool"}],
    messages=[
        {
            "role": "user",
            "content": "There's a syntax error in my primes.py file. Can you help me fix it?",
        }
    ],
)
```